**Which user actions remove a hook-created worktree in Claude Code?**

Leaving an interactive Claude Code session that runs in a worktree built by your `WorktreeCreate` hook can end in removal two ways. Either you accept removal at the exit prompt, or the session is unnamed and has no changed or untracked files, so Claude Code removes it without asking. Removal also happens mid-session if you tell Claude to exit and remove the worktree and it calls the `ExitWorktree` tool, and when you delete a background session running there. Each of these fires the `WorktreeRemove` hook event.